Tomás is building a dashboard for a marketing team that groups Claude models into families, each with its own color. He is about to write a fixed switch statement and wonders which family names it must cover.

The Claude Models API defines these names as `ModelLine`, a value that identifies a Claude model line, such as `opus` or `sonnet`. It takes one of five values:

- `"haiku"`
- `"sonnet"`
- `"opus"`
- `"fable"`
- `"mythos"`

The list is not closed: more lines may be added as new values. Tomás gives each of the five lines a color and adds a default branch, so that a line added later is shown in a neutral color instead of breaking the dashboard.